# Glossary: the capabilities you attach to a Managed Agents agent

These terms describe arrays in the CreateAgent body of Claude Managed Agents, a beta API (`anthropic-beta: managed-agents-2026-04-01`).

**Agent toolset.** An entry in `tools` whose type is `agent_toolset_20260401`. The `tools` array has room for 256 entries.

**Default permission policy.** The toolset's `default_config` setting, written as `{"permission_policy": {"type": "auto"}}`.

**Per-tool config.** An item in the toolset's `configs` list that names one tool. The item `{"name": "web_search", "enabled": false}` turns off `web_search`, and the same shape works for `web_fetch`.

**Anthropic skill.** An entry in `skills` such as `{"type": "anthropic", "skill_id": "xlsx"}`.

**Custom skill.** An entry in the same array that references your own skill, such as `{"type": "custom", "skill_id": "skill_abc123", "version": "1"}`. An agent can list 500 skills.

**MCP server.** An entry in `mcp_servers` with a type, a name and a URL. The cap is 20 per agent, and no two may share a name.

```json
"mcp_servers": [
  { "type": "url", "name": "github", "url": "https://api.githubcopilot.com/mcp/" }
]
```

**Vault credentials.** MCP auth and environment variables held in a vault. They are supplied when a session is created, through the optional `vault_ids` field of CreateSession:

```json
"vault_ids": ["vlt_abc123"]
```

**Metadata.** Key-value labels on the agent. The object is limited to 16 pairs, 64 characters for each key and 512 for each value.